**Q: We already have a model scanning our source code. Doesn't that make an outside AI red-team redundant?**

Not according to Anthropic's post "Preparing your security program for AI-accelerated offense". It says autonomous external red-teaming, meaning an AI offensive agent aimed at your own perimeter without credentials or source access, can catch things that source scanning doesn't see. The post names four examples: forgotten hosts, exposed management interfaces, default credentials and misconfigured storage. As for timing, Anthropic advises running the external agent on the same cadence as your inventory refresh, that is, as often as you update your inventory of internet-facing hosts, services and API endpoints.